# Briefing: reminder nudges for long Claude computer use sessions

**Finding.** Anthropic's May 13, 2026 guide to computer and browser use, which covers the Claude 4.6 family (Opus 4.6, Sonnet 4.6, Haiku 4.5) and Claude Opus 4.7, reported that the executor model running the agent loop can forget, on long sessions, which tools are available or which it should prefer. Two short reminders helped in Anthropic's testing. The guide classes them as experimental techniques, not blanket recommendations.

**Batch reminder.** The custom tools `computer_batch` and `browser_batch` execute a list of sub-actions in one tool call. If they are exposed alongside the standard tools and the model is seen chaining single-action calls where a batch would be appropriate, append a short system-level nudge after the next tool result: "Remember you can use computer_batch to combine sequential actions in a single tool call when they don't depend on intermediate screenshots." The aim is to pull the model back toward batching without dictating exactly when.

**Advisor reminder.** The advisor tool (beta) lets the executor consult a higher-intelligence model. That advisor has no tools and no context management, so it returns only text advice and cannot click or browse. Executors easily forget that it exists. After more than about 20 turns without an advisor call, append a brief note that it is available for planning or course-correction moments. Anthropic's reference implementation adds a one-line hint on a 20-turn cadence.

**Cost and caution.** Anthropic describes both nudges as light-touch context injections rather than system-prompt rewrites, at a few tens of input tokens per append. Where the system prompt is already long or cache breakpoints are precisely placed, it advises weighing the lift against the added invalidation risk.